Owen administers Claude for a manufacturing company's Enterprise organization. He has heard that there is a new, combined way for staff to use Claude, and his security counterpart wants recommended practices to review before anything changes.

Two resources match these two needs. For Owen, the Help Center has an article titled "Set up and manage the new unified Claude experience for your Enterprise organization," which, as the title indicates, is addressed to Enterprise organizations. For his colleague, there is a guide called "Claude Cowork and unified Claude security best practices," covering both Cowork and unified Claude.

Each is linked in the reference list on Claude Academy's "Set up and govern Cowork" page. Owen can take the Help Center article for setup and ongoing management and forward the guide to the security team.